After wrapping a Claude support chatbot in an HTTP service, a developer still has to decide how replies travel from that server to the customer's client. Real-time streaming over this link makes working with a large language model (LLM) feel smooth and interactive. The mechanism that allows such server-to-client streaming is Server-Sent Events (SSE), an optional characteristic of the service alongside caching and context retention.